**My deploy script polls until the EFS bucket's status is `active` and the workspace read-back shows external storage. That proves the attach is live, correct?**

Neither signal proves it. With customer-owned storage in the Enterprise Frontier Safeguards (EFS) beta, the `active` status follows a successful Admin API attach request, but the attach takes effect later. Reading the workspace back doesn't show that moment either.

The evidence is in the bucket: look for new objects arriving under `slab/` or `safeguards-data/slab/`.

One case defeats that check. When a different workspace is already sending data to the same bucket, new objects don't show that this particular attach has taken effect. In that situation, ask your Anthropic account team before you send real traffic.